**Importing identity provider groups without disturbing member access**

An admin who wants to assign custom roles to groups from an identity provider first pulls those groups into Claude Enterprise over SCIM directory sync. The risk to avoid is syncing Members, which can affect provisioning and member access, so at the prompt offering Groups, Members or Both, only Groups should be picked. Imported groups are listed as SCIM-sourced and take custom roles the same way manual groups do. The process starts at Organization settings > Groups with the SCIM sync section's "Check for updates" button.